**Q: I assumed Claude Desktop's local copy of our Enterprise Admin Console config includes all our lists, like allowed folders and network hosts. Does it?**

It doesn't. The partial copy that each device keeps from Claude Desktop 2.7032.0, and applies at launch before the current configuration downloads, leaves out lists such as the folders and the network hosts the app may use. It also doesn't record whether the Claude and Code tabs are available.

One list is an exception: the copy can hold the **Disabled built-in tools** list. It can also hold the **Skip WebFetch domain check** switch when that switch is turned on.